**Last touch in the Small Business plugin's CRM field mapping**

Last touch is one of the values that skills in Anthropic's Small Business plugin read from a CRM, and `crm-of-record.md` maps it to a different field in each system. HubSpot uses `notes_last_contacted`. Salesforce uses `LastActivityDate`, which is set by completed Tasks and Events and is null on a record nothing was ever logged against. Zoho CRM uses `Last_Activity_Time`, which is populated on Deals but frequently null on Leads.